An on-call engineer, Mei, maintains alerting for a Python service that calls Claude. Her code matches words in error messages to classify failures, and she has little structured information about why a given response stopped. The service pins version 0.86.0 of the Anthropic Python SDK.

Two consecutive releases of the Anthropic Python SDK help her. Version 0.87.0, released on 2026-03-31, added an error type field to `APIStatusError`, so she can classify failures by type. Version 0.88.0, released on 2026-04-01, added structured `stop_details` to message responses. At least 0.88.0 gives her both. One caution applies if she jumps far ahead and uses beta types: version 2.25.0 (2026-12-22) made `stop_details` a union there, so code must check its type before reading a refusal's fields.